Claude Platform's search results feature lets an application send its own content in `search_result` blocks, each labeled with a source and a title that Claude's citations repeat. Its HIPAA status reads Eligible. The data handling listing ties this status to a specific endpoint, `/v1/messages` with a `search_results` source, which is also the endpoint named for the feature's zero data retention status (Eligible, with restrictions on Covered Models).